**What can I join `anthropic-workspace-id` against?**

*Data engineer here. We store this Claude API response header for each call. Which fields elsewhere on the platform hold the same ID? Default workspace edge cases welcome.*

Two fields match it:

- **`workspace_id`** in Usage and Cost Analytics API rows, which links a request to its workspace's reported usage and cost.
- **`scope`** on Developer API keys in the Admin API, which carries the ID of the workspace that a key is scoped to.

The default workspace needs no special handling in either join. It has a `wrkspc_` ID like any other workspace, and the header, the analytics rows and the `scope` field all carry that ID. One caution: the legacy Usage and Cost API reports show `null` for the default workspace's `workspace_id`.